A warehouse-support team shows Claude token consumption on several wall screens. Each screen refreshes every five seconds, and each refresh calls Anthropic for the numbers again.

That is faster than the legacy Usage and Cost API for Claude Console organizations supports on an ongoing basis. For sustained use, the supported rate is one poll per minute. Polling more often is acceptable in short bursts, such as downloading the pages of a paginated report one after another. Dashboards that need frequent updates should cache results.

The fix is one backend job that calls `/v1/organizations/usage_report/messages` once a minute and stores the response, with every screen reading the stored copy. Five-second polling would gain little anyway, since usage data typically takes up to about 30 minutes to appear. The team's multi-page monthly download can still run quickly as a burst.